comment-analyzer, pr-test-analyzer and silent-failure-hunter are three of the review agents in the PR Review Toolkit plugin. comment-analyzer verifies comment accuracy against the code, identifies comment rot and checks documentation completeness. pr-test-analyzer reviews behavioral test coverage, identifies critical gaps and evaluates test quality. silent-failure-hunter finds silent failures, reviews catch blocks and checks error logging.